**What to log as proof of a submitted response**

*Our ticketing job should mark a Safety Case as answered. Do I have to poll for some acknowledgment after calling `respond`, or is it in the reply?*

It's in the reply. When a respond request to the Safety Cases API (in beta, part of the Compliance API) succeeds, you get a 200 response that holds the closed Safety Case, with `status.reason.type` set to `responded`. That confirms that Anthropic has received your response, so your job can check the status code and that field, then mark the ticket.

If the reply never reaches you, send the same response again. An identical retry returns 200 and changes nothing.